**Use the token, refresh it, or relink**

Three steps, tried in sequence, restore billing when your service account on its own can no longer charge a customer who shows as **Linked** in Claude Platform OAuth linked billing (beta). Send the Claude API request with that customer's access token. When the token has expired, refresh the OAuth tokens beforehand. Link the customer again if no refresh token is on hand or the refresh answers `invalid_grant`. This situation arises after you turn off operator-only authentication, which leaves the customer's token as the only way to bill them, and it shows up as `403 user_profile_not_billable`.